The buyer-list skill, part of the Investment Banking plugin in Anthropic's anthropics/financial-services repository, runs as a six-step workflow. Step 1 is to understand the target, the company being sold. Step 2 identifies strategic buyers, and Step 3 identifies financial sponsors. Step 4 prioritizes the list by sorting buyers into tiers. Step 5 maps contacts, and Step 6 produces the output.